"Use as-is" is one of three trust levels in the `ai-tool-handoff` skill of Anthropic's corporate-legal plugin (`claude-for-legal` repository). A trust level sets how much checking the output of a bulk-review tool like Luminance or Kira receives. At this level, the tool's results are ingested directly into diligence findings. It applies only if `~/.claude/plugins/config/claude-for-legal/corporate-legal/CLAUDE.md` specifies it, and the skill describes that setting as rare.